**Q: I assumed the `content` array in a Claude code execution result held whatever the code printed, but my parser finds no text there. Where is the printed output?**

Printed output lives in a separate field. In the Claude Messages API, a `code_execution_result` object puts standard output in the `stdout` string and standard error in the `stderr` string, with the numeric exit value in `return_code`. The `content` array is a list of `code_execution_output` items, and each item carries a `file_id` string rather than text.

```json
{
  "type": "code_execution_result",
  "stdout": "done",
  "stderr": "",
  "return_code": 0,
  "content": [
    {"type": "code_execution_output", "file_id": "<file id>"}
  ]
}
```

Read `stdout` for text and `content` for file IDs.